**Troubleshooting: the same request gave different facts in a new conversation**

**Symptom.** You asked a generative AI tool for specific facts, such as several sources and some exact figures. Later you sent the identical request in a fresh conversation, and parts of the second answer differed from the first.

**Cause.** Claude Academy's AI Capabilities and Limitations course traces this to Next Token Prediction, the core mechanism of generative AI. The model composes each answer one word at a time, guided by what tends to follow what. Variation between two runs of an identical request comes from the sampling in that process.

**Where to look.** Set the two outputs side by side and note what held steady and what moved. Give most of your attention to the precise items, since fabrication concentrates in specificity: names, dates, statistics, citations, URLs and quotes. The need for verification rises with the precision of the claim, so an exact date or a direct quote deserves a check against something you can confirm independently. Both versions may sound equally sure, because the generative process behind the fluent wording is the same one that fabricates.

**What reduces the problem.** Several product features exist specifically as mitigations for this limitation:

- citations
- uncertainty signaling
- constrained generation
- generator-verifier loops

These features push the limitation further out. If your request depends on checkable specifics, try it again in a tool with citations enabled and verify the details against the sources it supplies.